The `supplier-selection` skill in Anthropic's StockPilot workshop picks the candidate supplier with the highest weighted score and specifies an order of tie-breaks for equal scores. The lowest `unit_price` wins first. If prices also match, the lowest `lead_time_days` wins. Should both match, the choice falls to alphabetical order of `supplier_id`.